**Clearly stated rules that Claude might still break**

An article arrives from Claude with emojis in it, a mention that an AI wrote it, or an unprofessional tone. The prompt had plainly asked for no emojis, no reference to AI authorship, no clichéd or overly casual language, and a professional, technical voice. Stating constraints clearly doesn't guarantee that all of them are followed when a single request to the Claude API contains many. This pitfall is the long prompt problem, and it is a situation where chaining, meaning splitting work into sequential requests, becomes valuable.